**Q: Web search is off for our whole Claude Enterprise organization. I have several admin permissions through my custom role. Can I flip it on for everyone?**

Not through those admin permissions. Which capabilities are enabled at the organization level is governed separately and isn't part of them. Capabilities are Claude's built-in features, such as chat, Claude Code, and web search, and their organization-wide toggles remain available only to Owners and Primary Owners. The toggle acts as a main switch: while a feature is disabled for the organization, no custom role can grant it. Ask an Owner or Primary Owner to enable web search first. After that, custom roles decide which members set to "Custom" get it.